Keeping matters separate in anthropics/claude-for-legal rests on two settings. `Cross-matter context` must be `on` before files from a different matter may be read. The `## Matter workspaces` entry in the practice-level CLAUDE.md decides whether matters are used at all; in-house users have it disabled by default and work from practice-level context. Once it is enabled, an active matter supplies its `matter.md` and receives outputs in `~/.claude/plugins/config/claude-for-legal/ip-legal/matters/<matter-slug>/`. Lacking one, the user is asked to say `practice-level` or run `/ip-legal:matter-workspace switch <slug>`. The ip-legal plugin's ip-clause-review skill follows these rules.